**A checklist after the pilot**

A pilot that let Claude use an energy company's internal tools went well, and Henrik, the security lead, wants a list of what to tighten before a wider rollout.

For MCP Tunnels (private beta), which connects Claude to private MCP servers through cloudflared (Cloudflare's tunnel agent) and Anthropic's MCP Gateway, the best practices include:

- Restrict `allowed_ips` to the smallest CIDR ranges that cover the MCP servers.
- Alert on log warnings, errors and unusual patterns.
- Rotate certificates on a regular schedule, or immediately if compromise is suspected.
- Apply gateway updates promptly, and pin images by SHA256 digest.
- Give the gateway and cloudflared only the required network access.
- Have MCP servers expose only necessary functionality.
- Protect credentials at rest with appropriate file permissions, encryption at rest and secrets management. These live in `tunnel-data/` for Docker Compose and in the credentials Secret for Helm.